Diego is designing an internal form where team leads request that Claude's sessions be let through to a website. His draft has ten inputs, and he suspects that most are unnecessary.

The form feeds Create Bundle Domain, the beta Claude Tag endpoint of the Claude API that adds a network rule to a Bundle. Its minimal request body has two fields. `action` is an object saying what happens to the requests, and `match` is an object with a `hosts` array saying which requests are covered:

```json
{
  "action": {"type": "allow"},
  "match": {"hosts": ["example.com"]}
}
```

`action` can also be `{"type": "block"}`. A host entry is a hostname, or `*.` followed by a domain, and `*.example.com` does not cover `example.com` itself. Inside `match`, the fields `methods`, `path_patterns`, and `ports` are optional, so Diego moves them to an advanced panel.